A consulting team lead kept flipping to the Usage page in the middle of long Claude Desktop sessions to see roughly what the work was costing. She wished the number were visible right where she types.

In a third-party (3P) deployment, the setting is `inferenceModelPricingEnabled`. Claude Desktop v4.16336.0 (2026-11-03) changed it so that, when it is on, each session's estimated cost shows above the message box in Cowork, Chat and Code, not only on the Usage page. Her administrator needs to turn it on.

One other setting takes priority over that spot. `sessionStatusLine` shows a line of text printed by a program that the app runs, and where it is set, the program's line appears above the message box instead of the estimate.